A team lead at a logistics company reviews every tool before his developers adopt it. One of them asked to add Kotlin language support to Claude Code, and his first question was about origins: whose language engine runs underneath?

The marketplace listing for the Kotlin LSP plugin answers this directly. JetBrains' official Kotlin Language Server powers the plugin, and the plugin leverages technology from IntelliJ IDEA. The Kotlin intelligence that it brings to Claude Code therefore comes from JetBrains' own server.

The installation command points to the same origin, since the package name begins with JetBrains:

```
brew install JetBrains/utils/kotlin-lsp
```

That tool requires Java 17 or later. In his review notes, the lead recorded two names: JetBrains for the language server, and IntelliJ IDEA for the technology it draws on.